**Q: What does "preserved thinking" mean on Claude Platform? Is it some storage for Claude's reasoning?**

The term names a set of checks. In the Messages API, Claude's reasoning before an answer arrives as thinking blocks, and you send those blocks back in `messages` so that Claude keeps its earlier reasoning. Preserved thinking is the checks that determine whether Claude can use the blocks you return from earlier turns.

It matters most when your app edits history. Changing the system prompt, the tools, or earlier messages can make later thinking blocks invalid, and the preserved thinking rules say which edits are safe. For an ordinary follow-up turn, append the whole response and leave its thinking blocks unchanged, including the empty ones.